After a customer-managed encryption key (CMEK) has been registered on Claude Platform on AWS, linking it to a workspace depends on permissions from two IAM namespaces. On the key itself, the principal doing the attaching needs `kms:DescribeKey`, `kms:Encrypt`, and `kms:Decrypt`. In the `aws-external-anthropic` namespace, the step is authorized as an operation on the workspace, so the action that applies is either `CreateWorkspace` or `UpdateWorkspace`.